**Why a saved Google token doesn't belong in a config file**

A token pasted into a script or settings file has only a short lifetime, so storing it is the wrong approach for raw HTTP calls to Claude Models on Google Cloud (Anthropic managed). Produce a fresh one at the moment of use and pass it as the Bearer value. The token comes from Application Default Credentials, and on a machine that has the gcloud CLI, the command that outputs it is:

```bash
gcloud auth application-default print-access-token
```